**Our CFO wants the books closed in three business days instead of five. How does Anthropic's close-management skill fit everything in?**

For organizations targeting a faster close, the close-management skill in Anthropic's finance plugin gives an accelerated 3-day calendar, with T+1 as the first business day after month-end. T+1 has all journal entries posted, both automated and manual, along with all subledger reconciliations, bank reconciliation, intercompany reconciliation and the preliminary trial balance. T+2 covers all balance sheet reconciliations, the tax provision, consolidation, draft financial statements, flux (variance) analysis and management review. T+3 finishes with final adjustments, the hard close, the reporting package and the forecast update. The skill also sets prerequisites for this pace, such as automated recurring entries.